During an on-call shift, Sam wants a quick terminal check of which workspaces appear on a telemetry destination's list, without opening an editor or installing anything. Sam's company calls Anthropic directly with an API key.

One curl command against the Claude API's List Telemetry Destination Workspaces endpoint, in the beta organization API, does it:

```bash
curl https://api.anthropic.com/v1/organizations/telemetry_destinations/$DESTINATION_ID/workspaces \
    -H 'anthropic-version: 2026-10-21' \
    -H "Authorization: Bearer $ANTHROPIC_API_KEY"
```

Sam sets `DESTINATION_ID` to the destination's `tdst_...` ID and `ANTHROPIC_API_KEY` to the key, which travels as a bearer token in the `Authorization` header. The reply lists up to 20 entries by default, newest first, archived workspaces included. An empty page is expected when the destination's `workspaces.type` is `all`, since such a destination has no list.